Two descriptions of the Claude API Python SDK's 0.x to 1.x changes can conflict, and a developer then needs to know which one decides. The deciding list is kept in the `anthropic` SDK's own repository, in the file named `MIGRATION.md`. Fetching that file when possible gives the upgrade its authoritative set of changes.